The tax-season-organizer skill, from Anthropic's Small Business plugin, sets two rules about money figures in its output. Every amount is to be stated in the business's currency code. The USD 600 line, which is the payment threshold used to pick out contractors for the 1099-NEC candidate list, is US law, and Claude is told to name it as such when it appears.